**Q: Env var credentials on a self-hosted Managed Agents sandbox: supported?**

No. Claude Managed Agents (beta) does not offer environment variable credentials with self-hosted sandboxes.

An environment variable credential is a secret stored in a vault. Code in the sandbox sees a placeholder, and Managed Agents swaps in the real secret only in outgoing HTTPS requests to the hosts that the credential allows. If your design relies on that substitution to keep a key out of the model's direct reach, take this limit into account before choosing self-hosting. A cloud environment is the recommended option unless the agent's tools must run on infrastructure you control.